"Our cluster jumped ahead before we finished migrating. What do we fix first?" asks the engineer who runs a podcast-transcript editing agent. The agent uses self-hosted Claude Managed Agents on GKE, the cluster is now at 1.37.2-gke.1325000, and the move to the Agent Sandbox `v1beta1` API is incomplete.

The repair depends on which API versions the cluster serves, so the engineer lists them:

```bash
kubectl api-versions | grep agents.x-k8s.io
```

If `v1alpha1` and `v1beta1` both show up, the stored versions recorded on the resource types need fixing, a repair that could make every object of a type unreadable. If `v1beta1` is the only one listed, the work splits by environment. An environment whose install still uses `v1alpha1` needs its sandbox chart reinstalled, and the others need only the move's owner-reference update. Either way, the engineer checks the migration afterward.